Two routes bring a file that Claude should not trust into a conversation as tool output. The first is to ask Claude to read it with a tool, leaving the text out of the request. The second has the harness write the call itself once the next user message is in, using a declared file-reading tool, with the result message immediately behind. Earlier calls stay untouched, and every later version gets a fresh `id`. Each delivery is a `tool_use` / `tool_result` pair matched by `tool_use_id`.

```text
version 1: tool_use id = read_a, tool_result tool_use_id = read_a
version 2: tool_use id = read_b, tool_result tool_use_id = read_b
```